Being supported on Amazon Bedrock's `bedrock-mantle` endpoint and being open to every customer are separate matters. A developer planning a move from Claude Sonnet 5, which is open, to Claude Sonnet 5.5 (`anthropic.claude-sonnet-5-5`), which isn't listed as open, should check the newer model's criteria first. The same check applies to Claude Haiku 5.5 (`anthropic.claude-haiku-5-5`), Claude Opus 5 (`anthropic.claude-opus-5`) and Claude Opus 5.5 (`anthropic.claude-opus-5-5`) in Claude in Amazon Bedrock. The place to look is the AWS console page called Amazon Bedrock model access.